**Q: Do I have to send all twenty Claude Code tip messages, in sequence?**

No on both counts. The twenty tips and tricks messages in the Claude Code communications kit, which are Slack/Teams posts for use after launch, each stand alone and have no required order. An admin can post message 5 before message 1 without losing anything.

Two approaches are suggested. You can drip them out at one or two a week in your `#claude-code` channel, or you can pick just the five that match your team's gaps. Whichever route you take, replace the [bracketed placeholders], such as [file] and [module], before sending each one.